**Handling vulnerabilities from your existing trackers**

Teams that already run their work through a ticketing system, a vulnerability management tool, or a reporting tool can keep security triage and status in those same places. Vulnerabilities reported by Claude Security, the beta scanning feature for Claude Enterprise accounts, can be brought into such tools and also resolved from them. After you create a personal access token in Claude Security settings, the interface that does this work is the Claude Security API.